A sell-side process calls for a list of parties that might acquire the target company, and that list is known as a buyer universe. For this job, the Investment Banking plugin in Anthropic's GitHub repository anthropics/financial-services has a dedicated command whose output spans both potential strategic acquirers and potential financial acquirers. That command is `/buyer-list`, which the plugin's README summarizes as "Strategic and financial buyer universe".